A release engineer must write a Claude Code listing for skills that sit in one subfolder of a larger Git project with no plugin manifest, and he wants a complete model to copy. The README of anthropics/claude-plugins-official gives a template marketplace entry for such a skill-bundle plugin:

```json
{
  "name": "example-bundle",
  "description": "Brief description of the bundled skills.",
  "author": { "name": "Author Name" },
  "category": "development",
  "source": {
    "source": "git-subdir",
    "url": "https://github.com/example-org/sdk.git",
    "path": "packages/agent-skills",
    "ref": "main",
    "sha": "<commit sha>"
  },
  "strict": false,
  "skills": [
    "./skill-a",
    "./skill-b",
    "./skill-c"
  ],
  "homepage": "https://github.com/example-org/sdk"
}
```

The template has eight top-level fields: `name`, `description`, `author`, `category`, `source`, `strict`, `skills` and `homepage`. Its `source` object sets `"source": "git-subdir"` and adds `url`, `path`, `ref` and `sha`. He replaces the placeholder values with his project's details and writes each `skills` path relative to `source.path`, pointing at a directory that contains a `SKILL.md`.